**Blocking a Claude Code mod before it loads**

Suppose an organization wants Claude Code to keep out mods that start processes, and wants them stopped ahead of loading. That job falls to another mod, meaning plugin code with hooks that respond to Claude Code events. The organization gives its mod the power to refuse others at load time by listing it in `prependPlugins`. A mod placed there and used this way is called a policy mod, and it can be checked with automated tests run by `claude plugin test`.